**Sharing the external organization**

Both classes of Enterprise Frontier Safeguards (EFS) offering, promptable and non-promptable, fall under one organization rule: serve your own customers (end customers) from an external organization kept separate from your internal one. The rule doesn't require splitting the two classes from each other. They can share that external organization. The same holds where a substitute applies, so both can share the separate project on Claude Models on Google Cloud (Google managed) or the separate account on Amazon Bedrock.